**`/tui` in Claude Code**

`/tui [classic|fullscreen]` sets the renderer for Claude Code's terminal UI and relaunches into it. Passing `fullscreen` enables the flicker-free alt-screen renderer. Passing `default` selects the classic renderer, and on v2.1.327 or later `classic` selects it as well. Run with no argument, `/tui` prints the renderer that is currently active.

```
/tui
/tui fullscreen
/tui default
```